When Claude's reply has a `StopReason` of `tool_use`, Claude has requested tools, and someone has to run them and put the results into the conversation. In the Anthropic Go SDK this happens without hand-written loop code: the requested tools are executed in parallel, their results are added, and the next iteration sends the current messages to Claude again. The type responsible is `BetaToolRunner`, created through `client.Beta.Messages.NewToolRunner`.